**Preventing a migrated project from moving without its memory**

A project migrated from Claude Desktop on a cloud provider leaves its memory behind if it moves to the user's Claude account while that user has memory turned off. The window is short, since the move can start minutes after the user first opens Claude Enterprise in the desktop app. Where Anthropic has enabled memory migration for the organization, the order of steps is therefore browser first, app second: users whose memory isn't on yet visit claude.ai in a browser and switch on their memory setting.